**Q: My manager wants to know whether my Claude Code use is worth it. Is there a plugin that can put something together for me?**

Yes, the Claude plugin marketplace lists one called Receipts that is built for this situation. Receipts is a Claude Code plugin that generates a personal impact report about your own Claude Code work. Its listing names two intended uses: justifying your usage to a manager, and preparing a self-review. The listing describes it as "A personal Claude Code impact report for justifying your usage to a manager or a self-review." The report draws on your local session transcripts and your local git history, so it reflects your individual activity on your machine, and it shows what you shipped and where that work went.